The Wingspan connector is one of the items included in the Wingspan plugin for Claude, the marketplace plugin for asking about contractors paid through Wingspan, onboarding them and logging draft payments. It carries the same name as the plugin, Wingspan, and the address that it connects to is api.wingspan.app.